An engagement census, which counts in transcripts the artifacts that each scaffold instruction in a Claude agent's prompt demands, tends to return a mixed picture. One measured case illustrates it. A forced-reasoning ritual, an instruction requiring a reasoning block, counted zero everywhere. In the same case, an instruction to write a plan file was engaged in 17 of 20 runs. The numbers belong to that one measurement, and another app should run its own count.